Typing "Create an Excel spreadsheet tracking monthly expenses with formulas for totals" into Claude is enough to bring in the relevant expertise, with no command or manual trigger required. A user who wants to check what Claude drew on can watch its chain of thought as it works, where the package being used gets mentioned. That package is a Skill, and Claude picks it automatically from the request, whether it is built in by Anthropic or a custom Skill the user saved.